**The account team's part in linking AWS accounts**

Your Anthropic account team is involved whichever way you prepare an AWS account to send user profile IDs (for attributing Claude requests to end customers) to Amazon Bedrock. The account must be linked to the organization that creates the profiles. If you want zero data retention (ZDR) or Enterprise Frontier Safeguards for it, the team comes in first and explains how to start the link, which always begins on the AWS side. Otherwise the team comes in last: you tell them which accounts you linked after doing it in the Verification Portal.